**Do our site lists also cover where uploads can go?**

*We already decide which websites Claude may open in the built-in browser of Claude Desktop on third-party (3P). I take it that handles every upload destination for Code sessions too?*

It handles sites, with one gap. Restricting which sites Claude can open is how an administrator limits the sites that can receive a file from a local Code session. Those site lists, however, have no effect on uploads to `localhost`. Most uploads from the session's folders to a `localhost` page also proceed without the user's approval, whatever the permission mode. To limit the files themselves, set `allowedWorkspaceFolders`. Uploads require Claude Desktop 19.39161.0 or later and might not be available if you use the Enterprise Admin Console.